**Could someone show a complete Claude Java SDK example that builds a structured outputs request with the SDK's own schema check switched off?**

This builds parameters for `Model.CLAUDE_OPUS_5_6` with local validation disabled. Local validation is the schema check the SDK performs without sending a request.

```java
import com.anthropic.core.JsonSchemaLocalValidation;
// ...

static class BookList {
    public List<String> books;
}

void main() {
    StructuredMessageCreateParams<BookList> createParams = MessageCreateParams.builder()
        .model(Model.CLAUDE_OPUS_5_6)
        .maxTokens(2048)
        .outputConfig(BookList.class, JsonSchemaLocalValidation.NO)
        .addUserMessage("List some famous late twentieth century novels.")
        .build();
}
```

`BookList` is the class the JSON schema is derived from. The second argument to `outputConfig`, `JsonSchemaLocalValidation.NO`, is what skips the local check, and it's meant for compatibility issues such as an outdated SDK rejecting a schema the API accepts. The builder starts from `MessageCreateParams.builder()`, and the result is typed `StructuredMessageCreateParams<BookList>`.